A firmware developer has an AWS profile named `claude-work` on his laptop and assumes it will cover the three build machines he reaches over SSH. His company runs Claude Desktop on 3P, the app on a third-party inference provider, with `inferenceBedrockProfile` set to that name.

Code sessions over SSH to a Linux or macOS host sign in with that host's own profile of the configured name. Each user needs the profile on each host, so he creates `claude-work` on all three machines.

He should give the profile inference access only, because the `aws` commands that Claude runs on the host use it too. One exception changes the order: when `claudeCodeProcessWrapperEnabled` is on, a host's launcher leads. The Bedrock Mantle provider ignores `inferenceBedrockProfile` altogether and authenticates with a bearer token.